**When `parsed_output` is `None` or `null`**

`parsed_output`, read from the structured outputs helpers of the Claude Python and TypeScript SDKs, is `None` in Python and `null` in TypeScript if a `schema_enforcement_failed` response has no `text` block in `content`. That stop reason can come from models later than Claude 5.5 when output misses its schema, so check the stop reason first. In the same situation, the final message from a stream helper can close with a `tool_use` block whose `input` is incomplete.